**Stating an MCP group's purpose in its charter**

In two or three sentences, a Model Context Protocol (MCP) group explains what problem space it addresses and why the work calls for cross-cutting collaboration. The remaining content depends on the kind of group: concrete deliverables for a Working Group, or the discussions and knowledge-sharing to be facilitated for an Interest Group. This summary is the Mission Statement, the second item of the charter, preceded by Group Type, where the group declares which kind it is. The order comes from the template in SEP-2149, created 2025-01-15 and Final.